**Can I grant Security posture access but limit people to their own comments?**

*I'd expect lower roles on the claude.ai Security posture page to see fewer comments, say only the ones they wrote or ones added after they joined. Which setting does that?*

Neither **Can view** nor **Can manage** does. A member's role does not change which comments the page displays, so someone with either setting sees every comment that the page displays to an Owner.

That includes comments saved by other members and any comment saved before the member got access to the page. It also includes "reasons", the page's name for comments on an accepted risk for an automatic control or an information-only control. Giving a member either setting gives that member access to all of these comments.